After moving work from standalone Claude Design to Claude, a person may notice that a design system they customized never arrived. Editing does not make every design system eligible. Two kinds are excluded from the move: design systems that are empty, and design systems that were made from one of the built-in starter themes, edited or not.